A tool definition cannot go directly into the `Tools` field of `anthropic.MessageNewParams` in the Anthropic Go SDK for Claude. After you build an `anthropic.ToolParam`, one wrapping step remains: take its address, assign that to `OfTool`, and collect the wrappers in a slice. The wrapper type that makes this work is `anthropic.ToolUnionParam`.

```go
// addTool is an anthropic.ToolParam
wrapped := anthropic.ToolUnionParam{OfTool: &addTool}
tools := []anthropic.ToolUnionParam{wrapped}
```